**How a turn is grouped in a Claude Code trace**

With beta tracing on, the API calls, tool calls and hook executions of a Claude Code turn share one parent span. An API call shows up as `claude_code.llm_request` and a tool call as `claude_code.tool`. A hook execution shows up as `claude_code.hook`, but only where detailed beta tracing is in use. The parent opens when a user prompt starts the turn, and this root span is named `claude_code.interaction`.